To keep her setup code tidy, a freelance web developer building an online music-lesson site fetches everything as the page loads, including the object that she will later use for sound and picture. A teacher enters the lesson, and the video does not start.

Her browser app uses the Zoom Video SDK, and one call came too early. On Web, `client.getMediaStream()` is only valid after `join`. The session lifecycle reference in the partner-built Zoom plugin, found in Anthropic's knowledge-work-plugins repository, lists this timing as a common gotcha.

The fix is to move the call. She creates the client, calls `init`, calls `join`, and only after joining calls `client.getMediaStream()` to get the stream. Starting audio and video comes after that, with rendering driven by events. The reference states this validity rule for the Web platform specifically.